# How to check a file or a passage of text for a Claude mark

Detection tests whether content carries one of Claude's machine-readable marks. The route depends on whether you hold a file or text.

**1. For a file, use the Claude Content Checker.** This free tool reports whether a file contains a Claude-issued Content Credential. A Content Credential is signed provenance metadata that follows the open standard of the Coalition for Content Provenance and Authenticity (C2PA). Claude attaches one when it generates a supported file type, such as a PNG or JPEG, and its presence signals that Claude processed the file.

**2. For text, request access to watermark detection.** Detection of the watermark embedded in Claude's text is in private preview. It is open to eligible organizations, such as regulators, law enforcement, media, fact-checkers, independent researchers, educational organizations, and EU civil society groups. Select enterprises that must check marks on their own Claude outputs to meet EU AI Act obligations can also get it. Register interest with the Claude Watermark Detector Access Request Form. Anthropic plans to widen access to the detection API over time.

**3. Read a positive result narrowly.** A found mark means the content may have been generated or processed by Claude. It does not establish full provenance. Someone may have written the material and used Claude only to proofread, translate, summarize, or convert it, and the content may have been modified, excerpted, or combined with other material later.

**4. Read a negative result narrowly too.** Finding no mark does not show that the content is free of AI generation or processing. A model may have produced it before marking was supported for that model, or a file's metadata may have been stripped by format conversion, re-saving, or a screenshot.